**A poem, a greeting, and a well-known fact need no tool**

Ask Claude Opus 5.6 for a poem, say hello, or raise a question whose answer is stable knowledge, and the expected result is a direct reply even when tools are in the request. How readily a given server tool such as web search or code execution gets called depends on that tool's own trigger boundary. Direct answers for creative, conversational, and stable-knowledge turns are part of the Claude API's default tool choice, `{"type": "auto"}`.